**Can JSON serialization affect Claude prompt caching?**

*My Swift app replays conversation history with tool calls. The data is logically the same every time, yet cache hits are erratic. JSON objects are unordered, so key order shouldn't matter, right?*

For caching it does matter. The keys in your `tool_use` content blocks need a stable order. Some languages, including Swift and Go, randomize key order during JSON conversion, and that breaks caches. These two objects hold the same data but are not identical:

```json
{"city": "Oslo", "unit": "celsius"}
```

```json
{"unit": "celsius", "city": "Oslo"}
```

A cache hit requires 100 percent identical prompt segments, so verify what your app actually sends. Make its serialization emit the keys of each `tool_use` block in the same order on every request.